`<ImplicitUsings>enable</ImplicitUsings>` is the `.csproj` line to look for before pasting Anthropic's C# SDK examples for the Claude API into a project. Those examples assume that `ImplicitUsings` is on, and `dotnet new console` turns it on. When the line is absent from the project file, the `System` namespaces that the code needs have to be imported explicitly:

```csharp
using System.Linq;
using System.Collections.Generic;
using System.Threading.Tasks;
using System.IO;
```